Halfway through setup, a developer at a veterinary clinic chain renamed an outside appointments server from `booking` to `appointments` in one place only. The API now rejects the agent definition.

In Claude Managed Agents (beta, header `managed-agents-2026-04-01`), a Model Context Protocol (MCP) server is connected by two linked entries at agent creation. The `mcp_servers` entry gives `type`, `name` and `url`. An `mcp_toolset` entry in `tools` points back to it, and its `mcp_server_name` has to equal the server's `name`. The half-finished rename breaks both rules that the API enforces: `appointments` is declared with no toolset, and the toolset refers to `booking`, which is no longer declared. The matching arguments in the Python SDK:

```python
mcp_servers=[
    {"type": "url", "name": "appointments", "url": "https://mcp.example.com/"},
],
tools=[
    {"type": "mcp_toolset", "mcp_server_name": "appointments"},
],
```